**I'm building a GitHub helper on Claude Managed Agents in Ruby. It needs the built-in tools plus GitHub's MCP tools, but it has no reason to browse the web. What should `tools` look like?**

List both toolsets, and switch off the two web tools inside the built-in one:

```ruby
agent = client.beta.agents.create(
  name: "GitHub Assistant",
  model: :"claude-opus-5-6",
  mcp_servers: [
    {type: "url", name: "github", url: "https://api.githubcopilot.com/mcp/"}
  ],
  tools: [
    {
      type: "agent_toolset_20260401",
      default_config: {permission_policy: {type: "auto"}},
      configs: [
        {name: "web_fetch", enabled: false},
        {name: "web_search", enabled: false}
      ]
    },
    {type: "mcp_toolset", mcp_server_name: "github"}
  ]
)
```

`agent_toolset_20260401` is the built-in toolset. Its `default_config` makes `auto` the default permission policy for that toolset, and `configs` disables `web_fetch` and `web_search` individually. The `mcp_toolset` entry brings in the server named `github`. Credentials for that server stay out of the agent and arrive through a vault attached at session creation.